**Retiring a tool partway through a Claude Sonnet 5.6 conversation**

An agent that no longer needs one of its tools shouldn't edit its tool list if it returns thinking blocks to Claude Sonnet 5.6, since the tools, system prompt, and earlier turns must then remain unchanged. The same agent should be tested if it clears tool results, and it must pass along the entire history if the conversation switches models. For the removal itself, the mechanism to use in the middle of a conversation is the `tool_removal` block.